**Q: I'm new to clinical research. Apart from comparing entered data with the original records, what does a monitor do, according to Anthropic's clinical-trial-protocol skill?**

Section 10.7 of the skill's template, in the anthropics/healthcare repository, lists several activities besides that comparison, which is called source data verification. The monitor reviews regulatory documents: institutional review board (IRB) approval, informed consent forms (ICFs), the principal investigator's CV, training documentation and the delegation log. For a sample of participants, the monitor verifies signed consents and confirms eligibility.

The monitor also confirms that serious adverse events (SAEs) were reported to the sponsor and IRB within required timeframes, checks drug or device accountability records, identifies protocol deviations, and reviews data completeness and quality.